A nonprofit's Python admin toolkit already wraps four member operations for Claude Enterprise (claude.ai): listing, fetching, updating and removing. A volunteer developer adds a "log out of all devices" command and copies the same `client.organization.users` prefix out of habit.

That prefix is wrong for this one call. In the Anthropic Python SDK, `list`, `retrieve`, `update` and `remove` live under `client.organization.users`. The Admin API's sign-out endpoint is in beta, and its method is under `client.beta.organization.users`:

```python
import anthropic

client = anthropic.Anthropic()

user = client.beta.organization.users.sign_out("user_01AbCdEfGhIjKlMnOpQrSt")

print(f"id: {user.id}")
```

The client reads the key from `ANTHROPIC_API_KEY`, which should hold an Enterprise Admin API key with the `write:members` scope. Every sign-out request must carry `anthropic-beta: admin-user-sign-out-2026-10-08`, and the SDK attaches that header itself, so the toolkit needs no header code.